A developer is setting up Claude tools for a deal team and writing a short usage note. One analyst asks her what happens if someone starts the post-acquisition planning command and forgets to say which business it is for.

The answer is in the value-creation command of the private-equity plugin in Anthropic's anthropics/financial-services repository, which builds a post-acquisition value creation plan. The command file gives Claude this instruction:

```
If a company name is provided, use it. Otherwise ask the user for the target company details.
```

Her note can therefore describe two cases. When an analyst supplies a company name with the command, Claude is directed to work with that name. When no name is given, Claude is directed to ask the analyst for details about the target company. Leaving the name out is allowed, since the command covers that case with a question to the user.